**Who produces the short Operations page**

The short Operations page in the Claude for Manufacturing plugin is meant to come from a script and not from Claude's own writing. The morning-plant-pulse skill puts it this way: "you run it and report it, you do not write it." The input is whatever the compute engine produced during that same run. The instructions for the page load at step 3.4, and the script that does the rendering is `scripts/render_short.py`.